**Decision guide: a limit stopped your Claude Code work**

Two October 2026 releases of Claude Code added help for different kinds of limits. The right one depends on where the work runs and which limit it met.

**Are you in the VS Code or JetBrains panel on a Pro or Max plan?**
Look at the usage-limit banner. Version 2.1.301 (October 15, 2026) placed a "Get more usage" link there. The link was announced for those two plans and those two panels.

**Is nobody at the keyboard?**
Claude Code has an unattended retry mode, controlled by `CLAUDE_CODE_RETRY_WATCHDOG`. If waiting out a usage limit is acceptable, nothing more is needed. If a distant reset makes waiting pointless, use `CLAUDE_CODE_RETRY_WATCHDOG_MAX_USAGE_LIMIT_WAIT_MS`, also new in 2.1.301. It lets retry mode end the request at a usage limit whose reset is too far off.

**Did a routine in cloud sessions fail to start?**
Open the routine's page. Version 2.1.302 (October 16, 2026) added a banner there that gives the reason the most recent run never began. Reaching the organization's limit on concurrent cloud sessions is one such reason, and the banner is not restricted to it.

| Situation | Where to look | Added in |
|---|---|---|
| Pro or Max, VS Code or JetBrains panel | "Get more usage" link | 2.1.301 |
| Unattended retry mode | `CLAUDE_CODE_RETRY_WATCHDOG_MAX_USAGE_LIMIT_WAIT_MS` | 2.1.301 |
| Routine run that did not start | Banner on the routine's page | 2.1.302 |